Marisol runs a two-person candle shop and is about to let Claude draft replies to her customers' emails. Before she relies on it, she wants to know where the drafts are most likely to go wrong so she can watch for those spots.

The ticket-deflector skill, part of Anthropic's small-business plugin in the GitHub repository anthropics/knowledge-work-plugins, answers this in a reference file at `small-business/skills/ticket-deflector/reference/gotchas.md`. The file lists the edge cases where the skill is most likely to go wrong, and it names three. The first is matching the owner's voice instead of a generic "professional" tone. The second is flagging data gaps inline, inside the draft, instead of at the end. The third is handling several PayPal transactions for one customer. Each comes with a reason why it matters, a bad approach and a good one.